`Tools` in `anthropic.BetaAgentNewParams` holds the toolset of a Claude Managed Agents agent in Go. The entry below sets the `auto` permission policy (Go SDK 1.72.0+) and disables `web_fetch` and `web_search`. Under `auto` a call can pause for approval: unattended runs answer `deny`, and no application should `allow` every paused call.

```go
Tools: []anthropic.BetaAgentNewParamsToolUnion{{
    OfAgentToolset20260401: &anthropic.BetaManagedAgentsAgentToolset20260401Params{
        DefaultConfig: anthropic.BetaManagedAgentsAgentToolsetDefaultConfigParams{
            PermissionPolicy: anthropic.BetaManagedAgentsAgentToolsetDefaultConfigParamsPermissionPolicyUnion{
                OfAuto: &anthropic.BetaManagedAgentsAutoPolicyParam{},
            },
        },
        Configs: []anthropic.BetaManagedAgentsAgentToolConfigParamsUnion{
            {OfWebFetch: &anthropic.BetaManagedAgentsWebFetchToolConfigParams{Enabled: anthropic.Bool(false)}},
            {OfWebSearch: &anthropic.BetaManagedAgentsWebSearchToolConfigParams{Enabled: anthropic.Bool(false)}},
        },
    },
}},
```